The beta header for Claude Managed Agents, Anthropic's managed agent harness, has the required value `managed-agents-2026-04-01`. A raw HTTP request to a Managed Agents endpoint sends it like this:

```http
anthropic-beta: managed-agents-2026-04-01
```

With the SDK or the `ant` CLI there is nothing to add, because both set the header on your behalf. One exception applies: if the documentation page for the Managed Agents feature you are calling gives other header instructions, follow that page.